**`defer_loading` with strict mode on Claude 5.5 and earlier**

`defer_loading` is the Claude API flag that keeps a tool's definition out of context until Claude discovers it through tool search. On Claude 5.5 and earlier models, pairing it with strict mode does not make the API recompile the grammar that strict mode uses. The reason is how that grammar is built: on those models it comes from the full list of tools, which includes deferred ones. Tool search itself is available starting with Claude 4.5 models.